Which parts of a podcast studio's show-notes agent can live in code? Its developer currently recreates the agent, its stored credentials, its memory and its weekly schedule by hand, although the studio already uses Terraform. The Anthropic Terraform provider (beta, with breaking changes expected) has Claude Managed Agents resource types for these pieces:

- Agent and environment: `anthropic_beta_agent`, `anthropic_beta_environment`
- Vault and its credentials: `anthropic_beta_vault`, `anthropic_beta_vault_credential`
- Memory: `anthropic_beta_memory_store`, `anthropic_beta_memory`
- Deployment, which starts sessions on its schedule: `anthropic_beta_deployment`
- Skill: `anthropic_skill`, whose name has no `beta` in it

This list isn't exhaustive. The Terraform Registry lists further types and the data sources, along with each resource's arguments. These resources need a credential that acts in one workspace, such as a plain `ant auth login`. A project without Terraform would be better served by `ant apply`, the recommended tool in that case.